The interactive artifact in Claude Academy's portfolio performance review workflow is a dashboard that Claude builds with five requested elements. It has a portfolio summary with weighted returns for each period and performance versus benchmark. It has individual position cards showing total return, consensus rating, forward P/E and recent earnings surprise. A waterfall chart shows each position's contribution to total portfolio return, and a scatter plot compares YTD returns against forward P/E ratios to identify value opportunities. Drill-down capability lets a viewer see detailed performance metrics for each holding.